Finding an entry's ID, or reviewing a Claude Tag Bundle's host rules, needs no manual paging in Python, because the loop below requests further pages as needed, newest entries first. Expect rules that were added in claude.ai, some possibly read-only and beyond the API's ability to update or delete. Hosts allowed by credentials won't appear, so read the credentials separately. The method is `client.beta.organization.claude_tag.bundles.domains.list`, in the beta Claude Tag API for Claude Enterprise organizations.

```python
client = anthropic.Anthropic()

for domain in client.beta.organization.claude_tag.bundles.domains.list(
    "capp_011CZkZjLP1cWxj5EtMmdgbq"
):
    print(domain.id)
```